**10 MB parts, four at a time: uploading very large Zoom recordings**

Parts of 10 MB, with four part uploads running concurrently, are the settings shown for sending a very large Zoom recording to S3 in chunks. On the `Upload` class from `@aws-sdk/lib-storage` they are written `partSize: 10 * 1024 * 1024` and `queueSize: 4`. A listener on the `upload` object reports how far the transfer has got:

```javascript
upload.on('httpUploadProgress', (progress) => {
  console.log(`Upload progress: ${progress.loaded}/${progress.total}`);
});
```

These values appear in `chunkedUploadToS3`, an example in the Recording Download Pipeline of the partner-built Zoom plugin in anthropics/knowledge-work-plugins.